"SDK Wrappers and GUI Integration" is a use-case guide inside the Zoom plugin, a partner-built Claude plugin kept in Anthropic's knowledge-work-plugins repository on GitHub. Within the plugin's directory, the file is located at `skills/general/use-cases/sdk-wrappers-gui.md`. Its subject is building custom language wrappers and GUI applications with the Zoom Meeting SDK and the Zoom Video SDK.